`couchbase-natural-language-querying`, a skill in the Couchbase plugin for Claude, turns a plain-English data question into a SQL++ query. The query it writes is read-only and is grounded in the live cluster's schema, sample data and indexes. After producing the query, the skill runs it and returns the results to the user.